Suppose your team has already created its key with the AWS CLI command `aws kms create-key` and would like the remaining steps in code too. What remains on Claude Platform is adding that AWS KMS key and attaching it to a workspace, a permanent action. Those steps of customer-managed encryption key (CMEK) setup don't have to be clicked through in the Claude Console; to script them, use the Admin API.